# Four Kinds of Candidate Account, Compared

In Anthropic's Claude for Financial Advisors plugin, the file `partials/rules/account-only-systems.md` tells Claude how to present accounts from a system such as a custodian, which has no household record. Claude is to search by the household members' names and ask the advisor which accounts belong. Candidates arrive in different ways, and the rules treat them differently.

| Candidate | How Claude is told to present it |
| :---- | :---- |
| Returned by the search, owner's name matches | Listed with the owner's name, the masked account number, and the city and state the system gives |
| Returned by the search, owner's name doesn't match | Still listed, with the same details |
| Matched only through a person who is not an owner | Listed apart from the others with the role beside the name, where the system gives each person's role |
| In the same system household group as an account the advisor confirmed | Can be listed as a candidate, labeled with that grouping |

The third row exists because owner records can include people who have authority over an account without owning it. An agent under a power of attorney is one example and a view-only contact is another, and a name search finds them too. The label takes the form "[name] is [role] on this account, not an owner". Such an account is never presented as the household's own.

The fourth row covers systems that group accounts into households of their own. The rules call that grouping "a hint, not an answer". The advisor still says which accounts belong.